**Generative AI**

Generative AI is the category of artificial intelligence that creates new content. Large language models (LLMs) such as Anthropic's Claude belong to it. The distinction from other types of AI lies in the output: a generative system does more than analyze data that already exists, because it produces something new. When a business owner asks Claude to explain a service to a customer who has never heard of it, the explanation that comes back is newly created content.